**Where can I pin a geography for Claude Managed Agents? Everywhere the Messages API has it?**

Not everywhere. Data residency for Claude Managed Agents, meaning an `inference_geo` pin in the agent's model configuration, is listed as available on two platforms: the first-party Claude API and Claude Platform on AWS. Claude Models on Google Cloud (Anthropic managed) lists data residency for the Messages API alone.

The Messages API therefore has the wider reach, with all three platforms. Between the two platforms that list Managed Agents, the models differ: the Claude API includes the Claude Mythos models, while Claude Platform on AWS lists none of them and runs Managed Agents sessions with workspace geo `"us"`.